**An unthreaded request fell back earlier. Could that stop the same conversation from being saved when I later create a message thread for it?**

It could, through sticky routing on the Claude API. This routing begins when a create request or a request without `thread` falls back. For about an hour afterward, create requests for that conversation that include `fallbacks` might go directly to the fallback model, with no attempt on the model you requested. A message thread (beta) doesn't store turns written by a fallback model, so none of those are saved, and every answered one restarts the hour. You might end up uploading the full conversation each turn. Organizations or workspaces with zero data retention or customer-managed encryption keys are exempt.